No file should be deleted during the removal of a community skill until the user has seen the complete list of paths to be deleted and has agreed. Claude presents each of those paths first, and anything short of an explicit `yes` means the deletion does not proceed. This rule, "Confirm before removing files", is the third safety rule of the `uninstall` skill in the Legal Builder Hub, a plugin in Anthropic's claude-for-legal repository.